Availability of mid-conversation `role: "system"` messages in the Claude API is determined by two things: the model and the platform it runs on. These messages are operator instructions appended to `messages[]` after a conversation starts. An application should look at the model ID and the platform ahead of time and decide from them whether to send one. Sending the message and catching an error is not the way to detect support. Claude Sonnet 5 is one model ID for which the answer is no.